The Claude API is one of three platforms grouped under a single support entry for outcomes in Claude Managed Agents. Claude Platform on AWS and Claude Models on Google Cloud (Anthropic managed) are the others. For all three, the entry names the Managed Agents API, gives Beta as the status, and lists "All models." Outcomes are the feature that lets a session work toward a described result that a grader measures against a rubric.